`DCAppAttestService` is the Apple API used in the middle step of App Attest authentication for the Claude API. On an iOS or macOS app's first use of Claude on a device, the app asks Anthropic for a challenge, attests the device with `DCAppAttestService`, and trades the verified attestation for an access token. The Claude for Foundation Models Swift package (in beta, requiring the OS 27 betas) carries out these steps automatically and fetches new tokens as old ones expire, leaving no attestation code for the developer to write.